**A file was modified after Claude read it: does the edit go through?**

In Claude Code, a change made on disk since Claude's last read doesn't automatically block an edit. The edit is matched against the file's current content, which keeps it safe. It proceeds if the text to replace matches exactly and unambiguously and no prompt is needed to read the file, and the result mentions the other changes. Otherwise a fresh read comes first, for example when the text is stale or has several matches without `replace_all`. This is how the Edit tool handles its `old_string` input.